Keeping all SDK access in one place is the point of one design rule for macOS apps built on the Zoom Video SDK. Calls to the SDK are centralized in a coordinator/service boundary, and in the accompanying flowchart a Session Coordinator stands between the AppKit/SwiftUI views and the SDK. This recommendation appears under "Design guidance" on the macOS Architecture Concept page of the partner-built Zoom plugin, part of Anthropic's knowledge-work-plugins repository on GitHub.